**Turning footage into frames for Claude**

A developer who wants Claude to examine what happens in a video can first split the footage into individual frames, so that the model works with still images. Anthropic names Claude Opus 4.5 and Claude Opus 4.6 as models that can analyze video this way. These are the same two models described as having improved image processing and data extraction over their Claude predecessors.